**Tips for political conversations with Claude: steering the exchange**

Claude and other AI models can be used for political conversations, and Anthropic offers tips for doing so. Three of them concern what the user says to the model. First, push back if a response feels one-sided. Second, ask the AI to take a more nuanced and balanced approach. Third, tell it that you are looking for an honest discussion.